# Extra queries in `/math-proof:siege`

The `/math-proof:siege` skill in Anthropic's math-proof plugin has a judge sub-agent write a self-contained `proof.md` after its rounds of questions end. The judge works from instructions called briefs, and when a draft or refine brief permits it, the judge may ask further questions. These are extra queries.

The allowance has two limits. The judge may write up to 3 files at a time, named `DIR/extra_q{k}.md` in the run directory DIR, taking the next unused numbers k. Across the entire run the budget is 10, so once `DIR/extra_q10.md` exists no further extra query may be written.

When a judge's reply says it wrote such files, the orchestrating session confirms that they exist and runs them as a wave. A wave means one worker per query file, all launched in one message, with the bookkeeping command `SCRIPT answers DIR {Q1} {Q2} …` held back until every worker has returned, since a running worker is still writing its file. The session then relaunches the same judge step once, adding this first paragraph:

> "Your extra queries have been answered: read DIR/extra_q*.answer.md (the index says which exist). Finish the step now; do not write further extra queries in this step."

Should the relaunched step write a second batch anyway, those files stay on disk and go unanswered.

One safeguard for round waves does not apply here. After a round's wave and its one re-run, the run halts if answered plus partial queries on the last TOTAL line fall below the FLOOR number the script printed with its WAVE verdict, because the skill takes that as a sign of a systematic fault. Extra-query waves, like the commit wave, have no floor.